**Which position an MCP client can resume from**

Webhook deliveries from an MCP server can arrive out of order, which raises the question of what resume position a client may store. The answer is simple: store every one, and send the most recently received value on refresh. This works because the value never runs ahead of an unsettled event. Everything up to it has been acknowledged by the endpoint or given up by the server. The Model Context Protocol Events Extension (SEP-3415, created 2026-10-05) calls this a watermark and puts it in the body's `cursor` field.